Switching platforms does not take a company out of beta when it offers its customers bucket-held safety data for Claude. On AWS, both Amazon Bedrock (bedrock-runtime) and Claude Platform on AWS are marked Beta. On Google Cloud, the Anthropic managed and Google managed versions of Claude Models on Google Cloud carry the same mark, and so does the Claude API. In each of these five cases the status describes Messages API support for Enterprise Frontier Safeguards (EFS) for customer traffic.